**Preparing a classification evaluation on Claude**

A classification evaluation on Claude called for two preliminary steps, according to the Claude Cookbook guide "Retrieval augmented generation" of July 2, 2024. One was to develop test cases. The other was to look at Anthropic's guide to developing test cases. In the guide's end-to-end evaluation, a generated answer that named "build a strong input prompt" as the second step was marked incorrect, because that was a substantively different step.